**Q: Our team likes to keep everything in version control. With TestChimp MCP, I'm guessing the test plans live only in some hosted dashboard, and we write the actual tests ourselves?**

Both guesses are mistaken. TestChimp MCP, a QA listing in the Claude marketplace, keeps test plans as Markdown files in your own repo, according to its listing. It also works on the tests themselves: where coverage is missing, it writes or fixes Playwright tests. The coverage signals it reads come from your TestChimp project and include scenario coverage, API contract coverage and TrueCoverage from real user behaviour. So the plans are Markdown in the repository, and the tests it writes or repairs are Playwright tests.